Two routes normally resolve an authentication failure on the Claude API. You can set the `ANTHROPIC_API_KEY` environment variable, or you can run `ant auth login` and leave the SDK client's constructor empty. If you write raw HTTP requests with an OAuth token instead, the header matters, since `x-api-key` yields a 401 `authentication_error` for such a token. The correct header is:

```
Authorization: Bearer <token>
```